What makes a prototype into an app someone wants to use is motion and a few personal details. In a bucket list tool, that could mean greeting the user by name in the header, quietly calculating their age from a birthday, or animating a card when it is marked complete. To get these touches, the person asks Claude in a follow-up prompt for intro animations, hover effects or a setup screen that tailors the experience to them.